**Annotated listing: a streamed haiku from Claude in Ruby, line by line**

Seven working lines of Ruby are enough to show Claude's reply while it is being generated and then report how many output tokens the reply used. The listing uses the Anthropic Ruby SDK for the Claude API, and `client` is the SDK client object.

```ruby
stream = client.messages.stream(
  model: :"claude-opus-5-6",
  max_tokens: 64000,
  messages: [{ role: "user", content: "Write a haiku" }]
)

stream.text.each { |text| print(text) }

message = stream.accumulated_message
puts message.usage.output_tokens
```

*The request.* `client.messages.stream` receives three keyword arguments here: `model:`, `max_tokens:` and `messages:`. The model is written as a Ruby symbol, `:"claude-opus-5-6"`, the token limit is `64000`, and the conversation is one user message asking for a haiku. The return value is a stream object with helper methods, which the remaining lines call.

*The text loop.* `stream.text` is the helper for the reply's text. Iterating it with `.each` passes the block one piece of text after another, and `print` writes each piece to the terminal. This loop depends on the stream being unread, because `stream.text` yields nothing on a stream that has already been consumed.

*The final message.* `stream.accumulated_message` waits for the end of the stream and returns the message. Its `usage` holds the final usage, which is why `message.usage.output_tokens` is read at this point, and its `content` holds the content blocks.

*One request, two results.* Both helpers are called on the same `stream` variable, so the live text and the final token count come from a single call to the API. The two calls have to stay in the order shown, with `stream.text` above `stream.accumulated_message`.